A freelance web developer, Tomasz, wants the model name and the running cost visible while he works for a client. He writes a script for the Claude Code status line, the bar that prints his script's output from JSON sent on stdin, but `.display_name` and `.total_cost_usd` find nothing.

The values are nested inside objects, so the paths need a prefix:

- `model` holds `id` and `display_name`, for example `"claude-opus-5-5"` and `"Opus"`.
- `workspace` holds `current_dir`, `project_dir`, `added_dirs`, `git_worktree` and `repo`, which in turn holds `host`, `owner` and `name`.
- `cost` holds `total_cost_usd`, `total_duration_ms`, `total_api_duration_ms`, `total_lines_added` and `total_lines_removed`.

His corrected command is:

```bash
jq -r '"\(.model.display_name) \(.workspace.current_dir) $\(.cost.total_cost_usd)"'
```

The `total_cost_usd` figure is an estimate computed client-side, and it may differ from his actual bill.